`id` and `version_id` are the values used to download items listed on a Claude Compliance API chat message. For an entry in `files` or `generated_files`, pass its `id` to the content endpoint for that array. For an entry in `artifacts`, pass the `version_id` rather than the `id`. The arrays come from the Get chat messages endpoint, which is available to Claude Enterprise organizations.